A trip-planning agent searches flights, then hotels, then trains. Its developer wants Claude to reason about each result before picking the next lookup, since a late arrival changes which hotel makes sense. Her workaround is a fake "notes" tool that Claude calls to jot down its reasoning.

Interleaved thinking on the Claude API addresses this need: it enables Claude to think in between tool calls. After the flight results arrive, Claude can reason about them before it issues the hotel search.

Anthropic launched the feature in beta on May 22, 2025, the day Claude Opus 4 and Claude Sonnet 4 came out. At launch, a request enabled it with this beta header value:

```
interleaved-thinking-2025-05-14
```